**Errata for an internal slide deck on browser use**

A training deck about Claude's browser use tool, the client toolset through which Claude operates webpages in a browser that your application runs, contained four mistakes. The corrected statements follow.

**Slide 3 said:** "ZDR eligible, therefore HIPAA eligible."
**Correction:** The two statuses are independent. Browser use is eligible for zero data retention (ZDR), with restrictions for Covered Models, and its HIPAA status is Not eligible.

**Slide 4 said:** "The API rejects browser use requests that fall outside HIPAA readiness."
**Correction:** No such rejection happens. Requests that include the tool are not blocked, although the tool is not covered under HIPAA readiness. Receiving a successful response proves nothing about HIPAA coverage.

**Slide 7 said:** "Every Mythos version supports browser use on bedrock-runtime."
**Correction:** Through the Messages API, Amazon Bedrock (bedrock-runtime) lists Claude Mythos 5.2 and Claude Mythos 5.1 but omits Claude Mythos 5. That model is also missing from the lists for Claude Platform on AWS and Microsoft Foundry (hosted on Azure). The Claude API is one of the platforms that does list Claude Mythos 5 for the tool.

**Slide 8 said:** "Fable models are available for browser use on both AWS platforms and on Azure-hosted Foundry."
**Correction:** The AWS half is right, since Amazon Bedrock (bedrock-runtime) and Claude Platform on AWS each list Claude Fable 5.2, Claude Fable 5.1, and Claude Fable 5 through the Messages API. Microsoft Foundry (hosted on Azure) lists no Fable model for browser use.